A school's homework-help tool has a "reset" button in its admin screen that is supposed to blank out the assistant's text settings. The developer needs to know which settings can really be emptied.

The assistant is an agent on Claude Managed Agents (beta), a reusable configuration edited through updates. Four fields, `model`, `system`, `name` and `description`, are replaced by whatever new value an update sends. Only two of them can be emptied. Passing `null`, or `None` in the Python SDK, clears `system` or `description`:

```python
client.beta.agents.update(
    agent.id,
    version=agent.version,
    system=None,
    description=None,
)
```

Simply leaving those fields out would not work, because omitted fields keep their values. As for `model` and `name`, every agent must have both, so they can't be cleared. The reset button can swap in a different model or name but cannot leave either blank.